Consider an inventory lookup tool that a developer wrote for an agent running in a Managed Agents session. The session conducts the agent loop, but when it makes a custom tool call for that lookup, the developer's own code has to execute. A Python, TypeScript or Go application can hand this step to a helper in Anthropic's SDK for that language, on the Claude API or Claude Platform on AWS. The helper is the session tool runner, the Managed Agents variant of the tool runner, and it is a beta feature.